**Why an archived tunnel's hostname does not come back**

Once an MCP tunnel has been archived, its hostname is out of use permanently: the Claude API retires it and never allocates it again. Anyone who still needs that hostname should not archive the tunnel, since the step cannot be undone. The call with this effect is Archive Tunnel (`POST /v1/tunnels/{tunnel_id}/archive`), in the research-preview Tunnels API, which needs `anthropic-beta: mcp-tunnels-2026-06-22` and can change with no deprecation period.